**Can an MCP extension define its own result type? And what should a client do with an unknown one?**

Yes, extensions MAY add values. In Model Context Protocol (MCP) specification version 2026-07-28, `resultType` is the string in a response's `result` object that tells the client how to parse it, and the core protocol defines `"complete"` and `"input_required"`.

The set of supported `ResultType` values MUST be built from the core protocol's values, and it has to include any extra values from supported extensions that are advertised via capabilities.

A client that receives a `resultType` value it doesn't recognize MUST consider it invalid. A missing field is a separate case: servers on earlier protocol versions don't send `resultType`, and clients MUST treat its absence as `"complete"`.